A freelance consultant maintains an AI application for a client and reviews which tools her coding assistant will gain before she installs anything. She wants to know whether a monitoring plugin offers any way to put a question to an agent and follow what it is doing.

Raindrop, listed in the Claude marketplace under the tagline "Monitor your Agent", has three tools with "agent" in their names. They belong to its MCP server, which makes Raindrop tools callable from a coding assistant:

```
ask_agent_question
get_agent_conversation
get_agent_progress
```

Each name matches part of her question: `ask_agent_question` for asking, `get_agent_progress` for progress, and `get_agent_conversation` for the conversation. She finds them in the tool list at claude.com/marketplace/plugins/raindrop-ai, the page that also carries the "Add to Claude" link.